**Q: A teammate told me the Rootly plugin for Claude comes with seven skills. Is that the right count, and what are they called?**

Seven is correct. The Rootly plugin in the Claude marketplace includes `alert-triage`, `deploy-check`, `incident-communications`, `incident-response`, `on-call`, `retrospective` and `service-health`. Each skill handles one kind of task. For example, `alert-triage` recommends what to do with an alert, `deploy-check` gives a GO, CAUTION or NO-GO recommendation on a proposed deploy, and `retrospective` prepares a post-incident review. The slash commands `/action`, `/alert`, `/announce`, `/brief` and `/cover` do not add to the count, because they are aliases for skills already among the seven.